Getting test examples in front of the human quickly takes priority over Claude's own corrections when a skill is being developed. One instruction is even put in capitals: "GENERATE THE EVAL VIEWER *BEFORE* evaluating inputs yourself." It holds in Cowork and in Claude Code, and the emphasis is there because the Cowork setup, "for whatever reason", seems to discourage this step after tests run. Custom HTML is ruled out as a substitute. The tool that skill-creator, in the anthropics/claude-plugins-official repository, requires for the job is its `generate_review.py` script.